# Decision Guide: Four Checks Before Relying on Threshold Compaction

Threshold compaction is a beta Claude Platform feature that summarizes older conversation context automatically when input tokens hit a trigger. The checks below are for teams on Claude Models on Google Cloud (Google managed), Microsoft Foundry (hosted on Anthropic) or Microsoft Foundry (hosted on Azure).

**If the design calls for Managed Agents,** none of these three platforms lists threshold compaction for it. They list the Messages API only. Managed Agents does have a beta listing on the Claude API, Claude Platform on AWS and Claude Models on Google Cloud (Anthropic managed). On the three platforms covered here, plan on Messages API requests with a `compact_20260112` edit.

**If the design calls for a Haiku model,** choose Claude Haiku 5.5. It is the single Haiku model listed on each of the three platforms, and Claude Haiku 4.5 is absent from all of them.

**If the design calls for a Fable or Mythos model,** use Google-managed Google Cloud or Anthropic-hosted Foundry. Both list Claude Fable 5.2, 5.1 and 5 along with Claude Mythos 5.2, 5.1 and 5. Neither lists Claude Mythos Preview, so that model should not be assumed to work there just because other Mythos versions do. Azure-hosted Foundry lists neither family.

**When recording the feature's data handling status,** write down two separate answers. For zero data retention, threshold compaction is eligible, and restrictions apply to Covered Models. For HIPAA, it is not eligible.